**Worked example: four proposals before the MCP Inspector V2 Working Group**

Suppose four proposals reach the Inspector V2 Working Group (WG), the Model Context Protocol (MCP) community group building the new MCP inspector. Proposal review is one purpose of its Working Session, a 60-minute meeting held weekly on Wednesdays at 11:00 America/New_York at meet.modelcontextprotocol.io/tag/inspector-v2-wg. The WG Leads autonomously decide how proposals are prioritized, and they also handle meeting logistics and scheduling. Agendas go out at least 7 days ahead.

**Proposal A restructures code inside the Web Inspector UI.** This is technical design within scope, so WG consensus settles it.

**Proposal B is an additive spec change.** The WG must first reach consensus, and the change then needs Core Maintainer approval.

**Proposal C is a breaking spec change.** It follows the same route of WG consensus and Core Maintainer approval, and breaking or fundamental changes also require wider review.

**Proposal D asks the group to maintain an MCP server implementation.** Server implementations are out of scope, as are the core MCP specification and maintenance of MCP SDKs in TypeScript, Python or any other language. Taking on the work would be a scope expansion, which requires Core Maintainer approval.

Two other decisions have their own rules. WG Leads can triage and close an in-scope SEP (a numbered MCP proposal, such as SEP-2149) on their own authority, provided they document the rationale. Approval of a new WG Member rests with WG Member sponsors.

Notes from the session are published in the "Meeting Notes — Inspector V2 WG" discussion category of `modelcontextprotocol/modelcontextprotocol`.